`CLAUDE_CODE_DISABLE_OFFICIAL_MARKETPLACE_AUTOINSTALL` is a variable that can block Claude Code from adding Anthropic's official plugin marketplace, `claude-plugins-official`, on its own. By default, Claude Code adds that marketplace, a catalog of plugins, the first time a user starts an interactive terminal session. A managed policy is the other thing that can block this automatic step.